**Auto mode as the starting mode in Claude Code 2.1.284**

Auto mode, one of Claude Code's permission modes, became the mode that interactive terminal sessions and VS Code sessions start in as of version 2.1.284. The change applies only when no permission mode is configured, and it covers every plan and every provider. The `permissions.defaultMode` setting still overrides it, so a session with that setting in place starts in the mode that the setting names.